A Claude Platform user profile, the object a platform creates so Anthropic can tell one end customer's traffic apart, carries no field reporting whether it is linked to that customer's Anthropic organization. Retrieving the profile shows which programs apply through its `programs` field, but it gives no linked flag. The link is visible to the end customer, who finds the linked user profile listed under **Linked accounts** in Anthropic's Verification Portal at `portal.anthropic.com`.